**Q: Building an admin page for our agents' memory. Which store-level actions should the buttons map to, and can the table be filtered?**

A Claude Managed Agents memory store (public beta) supports five operations on top of creation: `retrieve`, `update`, `list`, `delete` and `archive`. For the table, `list` takes three filters. `include_archived` governs whether archived stores are included, while `created_at_gte` and `created_at_lte` bound the results by creation time, which suits a date-range picker. Put a confirmation on the archive button, because there is no unarchive. An archived store also can't be updated or attached to new sessions, so disable those controls on archived rows. Deleting an archived store is still possible.